`MaxIdle` is the field of `anthropic.SessionToolRunnerOptions` that governs the idle timeout of the session tool runner, the Go SDK helper that executes custom tools for Claude Managed Agents. Setting it to `anthropic.Ptr(time.Duration(0))`, a pointer to a zero duration, means that the runner has no idle timeout. In the example, `runTests` is a custom tool and `runCtx` is the runner's context.

```go
runner := client.Beta.Sessions.Events.NewToolRunner(runCtx, session.ID, anthropic.SessionToolRunnerOptions{
    Tools:   []anthropic.BetaTool{runTests},
    MaxIdle: anthropic.Ptr(time.Duration(0)), // no idle timeout
})
defer runner.Close()
```